**What shape should the MCP config JSON file have for the Claude Code Base Action?**

Start with a top-level `mcpServers` object. Each key inside it is a server name, and the value describes that server with a `command`, an `args` array and an `env` object. The README of `anthropics/claude-code-base-action` shows this format:

```json
{
  "mcpServers": {
    "server-name": {
      "command": "node",
      "args": ["./server.js"],
      "env": {
        "API_KEY": "your-api-key"
      }
    }
  }
}
```

In this example the server is called `server-name`, its command is `node` with the argument `./server.js`, and its `env` object holds `API_KEY`. Once the file exists, hand its path to the action through the `--mcp-config` flag in the `claude_args` input, for example `--mcp-config "path/to/mcp-config.json"`.